A plant manager using Anthropic's claude-for-manufacturing plugin should not need to re-upload the floor plan each time a report is requested. The design goal is one handover of the plan to Claude, with all subsequent reports, in whatever new task they run, placing each machine's figures in that machine's position on the floor. That goal is the stated reason for the plugin's floor layout contract, the file `floor-layout.md`.